A space (`"My Region"`), a colon (`"Region:Primary"`), a non-ASCII character (`"Région"`) or a control character (`"Region\t1"`) makes a custom header name invalid in an MCP (Model Context Protocol) tool definition, and so does an empty string. The party that must refuse such a definition is the client. The field concerned is `x-mcp-header`, which marks a tool parameter for exposure as an `Mcp-Param-{Name}` header on the Streamable HTTP transport. SEP-2243, created 2026-02-04, states this as a MUST; it has Final status and leaves out protocol changes made since.